**Avoiding extra output tokens while clearing the error**

Turning thinking on adds output tokens, which an app that deliberately runs `claude-sonnet-5-5` with thinking off probably doesn't want. That is the side effect of using the Claude API's `"drop_block"` option (beta header `thinking-binding-controls-2026-08-01`) against the "bound to a different conversation" error, because the option needs `thinking.type` set to `"adaptive"`. The alternative keeps your thinking setting as it is: edit the history and take the invalid thinking blocks out by hand. This applies whenever thinking is `"disabled"` or `"between_tools"`.